**My provisioning job retries on failure. What happens in the Claude Tag API if it attaches a Bundle twice, or detaches it twice?**

The two repeats behave differently. A Bundle can be attached to a given Slack channel or workspace at most once, so a second attach creates no duplicate. It returns `200` along with the existing Bundle target, which is the record of that attachment. A second detach returns `404`. For retry logic, this means a repeated attach needs no special handling, while the detach path should expect a `404` when an earlier attempt already went through. These status codes are for the Claude Tag API beta, available to Claude Enterprise organizations.